The grader that scores agent-made slide decks in one of Anthropic's Code with Claude workshops relies on LibreOffice running in a container, so a render image has to be built during setup:

```bash
docker build -t cwc-pptx-render .
```

This build comes last. Before it, a participant clones the repository, moves into `eval-driven-agent-development`, runs `npm install`, and exports `ANTHROPIC_API_KEY` with their Anthropic API key. Together these steps prepare a machine for the Eval-Driven Agent Development workshop.